Greptile, an AI code review company, had already built specialized investigative tools before it adopted the Claude Agent SDK. According to Anthropic's case study, these included utilities for grabbing codebase context, finding semantically similar functions and retrieving git history. The limitation was the orchestration layer, the part of the system that determined the order in which the tools ran. It forced them into a rigid flowchart, so although each step revealed new information, the system was locked into a predetermined sequence and could not act on it.